Suppose an admin wants Asana available to Claude in only a few channels. The time to address that is before the connector is saved, because saving can turn it on everywhere at once. In Claude Tag, a service's first credential added from the Claude's connectors tab becomes active in all workspaces and channels the moment it is saved, and the Asana connector follows this rule.